Fire risk assessment for home insurance is a practical use of Claude's vision capabilities presented in the Claude Academy course on Claude with Google Cloud's Vertex AI. Claude analyzes satellite images of a property, which replaces sending an inspector to each one. The system looks for dense, close-packed trees near the residence, access routes that are difficult for emergency services, and branches that overhang the residence.